**I work at a company with a lab as well as the usual product, marketing, and support people. Do Anthropic's open-source Cowork plugins have anything for those groups?**

Each of those groups has a matching plugin among the 11 that Anthropic open-sourced for Cowork. For the lab, Biology research searches literature, analyzes results, and plans experiments. Product management writes specs, prioritizes roadmaps, and tracks progress. The Marketing plugin drafts content, plans campaigns, and manages launches. Customer support triages issues, drafts responses, and surfaces solutions. According to Anthropic, its own team built these plugins and uses them.